Whether streaming changes format in a move from Amazon Bedrock to Claude Platform on AWS depends on your starting point. From `bedrock-runtime`, it does, because that integration delivers streams as AWS EventStream. From `bedrock-mantle`, it stays put. That integration, the Claude API and Claude Platform on AWS all share one streaming format, SSE.